# Worked example: which Claude Tag bundles reach which Slack conversation

A company using Claude Tag has three bundles, each granting Claude some access in Slack. An admin has placed "Company basics" on the **Slack** scope, which covers every connected workspace and channel, and "Engineering" on the Engineering workspace.

The third bundle, "Releases", is meant for the private channel `#releases` in that workspace. The admin opens the channel's page on the **Channels** tab at `claude.ai/admin-settings/claude-tag`, selects **Add** under **Claude's access**, chooses **Bundle**, and picks "Releases". The same steps on a workspace's page would attach a bundle to the whole workspace.

Because bundles stack from **Slack** down to the workspace and then to the channel, access now works out as follows.

| Conversation | What Claude has |
| :- | :- |
| `#releases` | Company basics, Engineering and Releases |
| `#general` in Engineering, no channel bundle | Company basics and Engineering |
| A channel in another workspace with no bundles of its own | Company basics only |
| A group DM in Engineering | Company basics and Engineering, the bundles on the **Slack** page and the workspace's page |

One-to-one DMs depend on the member. When a member has connected a Claude account, the DM runs under that member's own claude.ai account. A DM from a member who hasn't connected a Claude account reaches bundles.

Suppose "Engineering" and "Releases" each hold a credential that covers the same request. In `#releases`, Claude uses the one from "Releases", since the narrowest scope takes priority when credentials overlap. In `#general`, where "Releases" doesn't apply, Claude uses the credential from "Engineering".